**Q: We're on a third-party deployment of Claude Desktop. My checked-out base branch used to stay fresh after I started worktree sessions in Code, and now it falls behind. Did something change?**

It did. On third-party deployments, Claude Desktop v5.1231.0 (2026-11-10) stopped updating your checked-out base branch in the background after it makes a worktree for a Code session. The app still makes the worktree, but keeping the base branch current became your job. With that branch checked out, update it yourself:

```bash
git pull
```

The change was specific to third-party deployments of the app.